`'ended'` and `"succeeded"` are two different values that matter when reading batch output in the Anthropic Python SDK. The first belongs to the whole Message Batch: its `.processing_status` equals `'ended'` once processing is done and results can be accessed. The second belongs to a single entry: Anthropic's pattern prints an entry's message content only when `entry.result.type` equals `"succeeded"`. The entries come from `client.messages.batches.results(batch_id)`.

```python
import anthropic

client = anthropic.Anthropic()

for entry in client.messages.batches.results("batch_abc123"):
    if entry.result.type == "succeeded":
        print(entry.result.message.content)
```